**What a request carries when Claude uses a skill**

Putting a skill to work in a message involves more than naming it. In the Claude Cookbook's October 15, 2025 Python tutorial, such a request has a `model`, `max_tokens=4096`, the user's `messages`, a `container` of the form `{"skills": [...]}`, the code execution tool, and beta flags for code execution, the Files API and skills. Although `client.skills`, used for managing skills, needs no beta header in SDK 2.x, the tutorial sends these messages through the beta method `client.beta.messages.create`.

```python
tools=[{"type": "code_execution_20250825", "name": "code_execution"}],
betas=["code-execution-2025-08-25", "files-api-2025-04-14", "skills-2025-10-02"],
```